To show its valuation work, an initiation report lays out a 30-40 row discounted cash flow (DCF) calculation, an 8-10 row weighted average cost of capital (WACC) calculation, and two sensitivity tables. Its comparable companies table is summarized statistically as "max/75th/median/25th/min", and another 2-3 financial or competitive tables round out the set. These table requirements are items in the Quality Control Checklist for Initiation Reports, from the initiating-coverage skill in Anthropic's anthropics/financial-services repository.